**Unsetting `ANTHROPIC_PROFILE` or the federation variables**

`ANTHROPIC_PROFILE`, `ANTHROPIC_FEDERATION_RULE_ID` and `ANTHROPIC_ORGANIZATION_ID` make Claude Code authenticate with a named Anthropic profile or with Workload Identity Federation. To stop that, unset `ANTHROPIC_PROFILE`, or either one of the two federation variables, in the shell where you start Claude Code:

```bash
unset ANTHROPIC_PROFILE
```

Then remove the variable from any other place that sets it, such as `~/.zshrc` or `~/.claude/settings.json`. Restart Claude Code and run `/login` to choose your claude.ai account.